For user-level outbound calling in Zoom Phone, four granular OAuth scopes apply, and each carries an `:admin` or `:master` suffix. Adding an exception rule maps to `phone:write:user_outbound_calling_rule`, and deleting one maps to `phone:delete:user_outbound_calling_rule`. Listing exception rules or getting countries and regions maps to `phone:read:user_outbound_calling_rule`. Updating a rule or the countries or regions maps to `phone:update:user_outbound_calling_rule`. The Outbound Calling table of `granular-scopes.md`, in the Zoom plugin within anthropics/knowledge-work-plugins, holds these entries.